**`name` and `title` in the MCP 2026-07-28 `Implementation` interface**

`name` and `title` are two fields of `Implementation`, the interface that describes an implementation in the Model Context Protocol (MCP) schema, version 2026-07-28. The required `name` is intended for programmatic or logical use; it served as a display name in past specs and acts as the fallback when `title` isn't present. The optional `title` is intended for UI and end-user contexts, and it is optimized to be easily understood even by people unfamiliar with domain-specific terminology.